If you ask the Compliance API to remove a project in the new projects experience, or one of that project's files, and the operation cannot run, the reply is a 503 of type `overloaded_error` that reads "The delete was not run, and nothing was deleted." The affected routes are the project delete, `DELETE /v1/compliance/apps/projects/{project_id}`, and the file delete, `DELETE /v1/compliance/apps/chats/files/{claude_file_id}`. Message wording might change over time, so recognize this case in code by checking `error.details.error_code` for the value `deletion_not_run`.